### Console or API for EFS status notifications?

*Hello! I don't write much code. Can I turn on customer status notifications for Enterprise Frontier Safeguards (EFS) by clicking, or does an engineer have to do it?*

Either route works. In the Claude Console, subscribe an organization webhook endpoint to **Program status updated**. An engineer using the API lists the event name in `enabled_events` instead:

```json
"enabled_events": ["user_profile.program_status_updated"]
```

That field is spelled `enabledEvents` in Java and PHP and `EnabledEvents` in C# and Go. Organization webhooks exist only on Claude Platform. If your organization is approved to offer EFS to its customers, you usually don't need to request access to them first.